Claude Team plans have two Claude Data features on by default: certified queries and live sharing. Certified queries are the official queries a data team has approved for new dashboards to reuse. Live sharing shows people in the organization results from the sharer's connections when they open a shared dashboard. Anthropic stated this Team default in the Claude changelog entry that announced general availability for both features.